A developer at a small consulting firm has been asked to stop relying on whoever remembers to take notes. The partners want a program on a Linux server that produces a written record of their Zoom meetings automatically, and she wants a worked design to start from.

The partner-built Zoom plugin for Claude, in the GitHub repository anthropics/knowledge-work-plugins, includes a use-case guide for this, titled "Transcription Bot (Linux)". It describes building a production-ready transcription bot with the Zoom Meeting SDK for Linux to automatically transcribe Zoom meetings. The file is at `partner-built/zoom-plugin/skills/general/use-cases/transcription-bot-linux.md`.

The guide proceeds in numbered steps. It begins by generating the tokens the bot needs, then initializes the Meeting SDK, joins the meeting, starts raw recording and subscribes to audio. Later steps send that audio to a transcription service and handle the results. The SDK examples are written in C++.